No waiting period separates confirming a plan change from having the new plan when a Claude Pro subscriber moves to Max. A person partway through a paid Pro period does not need to let that period run out first, because the upgrade to Claude Max is applied at once.